Six hotel listings are open in six tabs, and an event planner is flipping among them to type room counts and distances into a spreadsheet. Twice he has entered one venue's numbers in another's row.

Claude in Chrome, the browser extension for paid Claude plans, can manage multiple browser tabs simultaneously. It works through Claude's designated tab group, a separately colored group in Chrome that marks which tabs Claude is using. The planner drags all six listings into that group. Claude can then view and interact with every grouped tab at once, so he can ask in the side panel for a single comparison of capacity and location. He no longer has to switch between tabs manually to compile the information.